**I remember the memory tool as read-and-write only, all handled on Anthropic's side. Can Claude actually rename or remove files?**

Both parts of that picture are off. The Claude API memory tool supports six commands, all operating on files in a `/memories` directory: `view`, `create`, `str_replace`, `insert`, `delete` and `rename`. Together they let Claude create, read, update and delete files that persist between sessions, so removing a stale note or giving a file a better name is within its reach.

The tool is also client-side. Your implementation carries out the commands and controls the storage. Since that storage outlives the conversation, keep API keys, passwords, tokens and other secrets out of the files.